The comment on a Security posture attestation in claude.ai is not guaranteed to be removed when an operation fails. An attestation records an organization's standing on a security control, and its comment is the written answer saved with it. If an error occurs while someone is clearing or replacing the attestation, Anthropic might still have that comment stored afterward.